A member may belong to a group with a custom role that covers the Security posture page in claude.ai and still be unable to see that page. One thing to check is the member's role type on the Members page. If it says **User**, **Admin**, or another non-custom type, the custom role gives that person nothing on the Security posture page. The role type has to be **Custom** before the custom role's access takes effect.